Reviewing a teammate's pull request for a podcast-research agent, Ana spots a dated string, `agent-memory-2026-07-22`, added to some outgoing requests. It looks like leftover test data, and she is tempted to ask for its removal.

The string is a beta header. On Claude Platform, beta headers give access to experimental features and new model capabilities before they become part of the standard API. This one belongs to memory stores, the beta Claude Managed Agents feature that lets an agent carry information, such as a host's preferred topics, across sessions.

It should stay on memory store calls, because the Claude API, Claude Platform on AWS, and Claude Models on Google Cloud (Anthropic managed) require it there. If the project ran on Amazon Bedrock, those calls would use the beta header `managed-agents-2026-04-01` in its place.